To check campsite availability on park websites, an outdoor-trip planner boots a full virtual desktop, opens one browser window, and has Claude work from screenshots. Nothing outside that window is ever touched.

The browser use tool, `browser_toolset_20260801`, matches this job more closely. It launched on August 19, 2026, and worked inside a browser viewport rather than a whole desktop. It also read the page itself: the accessibility tree, elements, forms, and tabs. A date picker or a campsite list is then available as page structure, on top of screenshot-and-click control.

It launched as a client toolset, which means the developer's application hosts the browser that Claude drives. The planner can drop the desktop but still has to run a browser. At launch, the toolset was available on the Claude API for Claude Fable 5, Claude Mythos 5, Claude Opus 5, Claude Sonnet 5, and Claude Opus 4.8.